Before every measured latency search on a Claude API workload, the eval that will judge the latency changes gets checked, and the plan for the search needs prices. Both jobs draw on the same data: two side-by-side runs of the current setup over the same tasks, with no candidate change in them. Those runs, which also reveal the noise in seconds and in quality, make up the baseline run.